During code review, a game studio's build engineer notices that a teammate has added "always use semantic commit messages" to the repository's shared CLAUDE.md. The team never agreed on that habit, and it is simply how this one programmer likes to work. Should the line stay?

Anthropic's June 18, 2026 article on steering Claude Code advises against writing personal preferences into a project-level CLAUDE.md file. It draws the line this way: local files are for personal preferences, and project-level files are for preferences that are team-wide but specific to a given codebase.

The programmer loses nothing by moving the line. Every file-based method of instructing Claude Code has a user-level counterpart that loads for every session, whichever repository is open. The engineer can ask the teammate to put the commit preference there and leave the project's CLAUDE.md for what the whole studio team shares.